**My understanding is that the Zoom plugin's Hello World Zoom App learns where it's running from the SDK's initial config call. Correct?**

Correct. The Hello World Zoom App, an example in the partner-built Zoom plugin for Claude, initializes the Zoom Apps SDK with `sdk.config()`, and the response's `runningContext` field tells where the app is running. The call passes version `'0.16'` and four capabilities: `shareApp`, `getMeetingContext`, `getUserContext` and `openUrl`.

```javascript
let sdk = window.zoomSdk;

const configResponse = await sdk.config({
  capabilities: [
    'shareApp',
    'getMeetingContext',
    'getUserContext',
    'openUrl'
  ],
  version: '0.16'
});

const context = configResponse.runningContext;
```

The call sits inside the page's async `init()` function. The page displays the value after the label "Running in:" and compares it with `'inMeeting'` and `'inWebinar'` to decide whether to show meeting features.